To cap metered spend for a single scope and period as Terraform code, an Anthropic organization declares a spend limit resource. The configuration must state how much the cap is (`amount`) and what it applies to (`scope`), and it may also set `period` and `betas`. The resource that does this is `anthropic_beta_spend_limit`. It belongs to the Anthropic Terraform provider, `anthropics/anthropic`, which is pre-release software in public beta.